# Questions and answers: how Claude Tag decides which services Claude can reach

**Who can use this API?**
The Claude Tag API is limited to Claude Enterprise organizations. It is in beta, under the beta header `experimental-claude-tag-2026-10-21`.

**What is a domain entry for?**
It is a rule inside a Claude Tag Bundle that names hosts and either allows or blocks Claude's network requests to them. Three jobs call for domain entries: opening access to a service that takes no credential (a status API, for instance), cutting off Claude's requests to a host, and auditing which hosts a Bundle allows or blocks.

**The service that Claude must call requires an API key. Is an allow entry the right tool?**
No. For a service that needs a key or password, add a credential to the Bundle instead. A request that a credential matches does not need a domain entry as well.

**Which component enforces the entries?**
Agent Proxy, the network layer of Claude Tag. When Claude runs `curl` in a channel, the request passes through Agent Proxy, which lets it through when an allow entry matches and refuses it when a block entry matches.

**What happens to a request that matches no entry and no credential?**
Agent Proxy applies the network access setting of the channel's environment, which is the sandbox that Claude works in.

**Does that fallback always apply?**
There is one exception. If an entry names the host and allows only some methods or paths, Agent Proxy refuses the unmatched requests to that host instead of deferring to the environment. Allowing only some methods is the default for an allow entry, so the exception covers any allow entry created with hosts alone.